**Why a busy session sits far down the list**

Tomás built an internal "latest activity" panel from the first rows that the Claude Compliance API returns for `GET /v1/compliance/apps/sessions/local`. A colleague has been working in the same Claude Code session since last week and used it five minutes ago, yet the session is nowhere near the top.

The endpoint orders its `data` array by `created_at` descending, so the sessions whose first retained inference call is newest come first. When two sessions share a `created_at`, a fixed server-side order breaks the tie. The `updated_at` field, which records the last retained inference call, never participates in the ordering. The colleague's session therefore ranks by its start, however recently it was used. To rank by recent activity, Tomás has to fetch the sessions and sort them by `updated_at` in his own code.